`spend_summary` is a field of `BetaSpendLimitIncreaseRequest`, the object returned by the Claude API's beta Deny Spend Limit Increase Request endpoint. Its value is a `BetaSpendSummary` or null. A `BetaSpendSummary` is the per-member effective-limit report row of `GET /spend_limits/effective`. It carries nine fields: `actor`, `amount`, `auto_raise`, `currency`, `period`, `period_to_date_spend`, `scope`, `source` and `spend_limit_id`.